A florist in Manchester sees sample figures marked `USD` in the style guide of Anthropic's small-business plugin and asks whether her cash reports will come out in dollars. They will follow her own currency.

The plugin's artifact style guide requires every amount shown on a page to carry the business's ISO currency code, written in front of the figure, as in `GBP 1,240` or `AUD 18,400`. A skill reads the currency from the `## Business context` block, the stored profile of the business, and follows the rules in `shared/currency-and-locale.md`. The `USD` figures in the guide's examples only illustrate the shape of an amount and are not a default. If her business context records pounds sterling, each figure on her pages appears with `GBP`.